**My understanding is that doc-coauthoring has Claude draft by swapping out a section's placeholder with `str_replace`. Do I have that right, and what comes after the swap?**

That is right. In the Drafting step, Anthropic's doc-coauthoring skill (anthropics/skills repository) tells Claude to announce that it is drafting the section from what you selected, and to use `str_replace` to replace that section's placeholder text, such as "[To be written]", with the drafted content. What follows depends on where the document is kept. If it is an artifact, Claude provides a link to it. If it is a file, Claude confirms completion and says the section has been drafted in that filename. In both cases Claude asks you to read it through and indicate what to change, noting that being specific helps learning for the next sections.